**I'm new to fallback. When a second Claude model picks up a refused request, does it continue from where the first model's reasoning left off?**

Usually not. Fallback sends a request that a safety classifier declined (`stop_reason` of `refusal`) to another model, and that fallback model usually can't read the thinking the first model produced. Earlier reasoning therefore usually doesn't carry over, and your app shouldn't depend on the second model knowing something that appeared only in the first model's thinking. The answer comes from the fallback model, which has its own safeguards and might be less capable than the first. If the refusal came partway through a response, discard the partial output as well.